The canva-asset-rights-check skill tracks the provenance of assets, meaning where they came from, before a client or commercial handoff. It covers both Canva assets and supplied assets. The skill belongs to Canva Design Skills - Automations.app, a plugin made by Automations.app and listed in the Claude marketplace with twelve independent Canva design workflows.